**Q: Why does the PHP install line for Claude in Microsoft Foundry list two packages when our C# colleagues only ran one? Did someone paste an extra?**

Nothing extra was pasted. The PHP command installs Guzzle 7 alongside the Anthropic SDK, so two package names are correct:

```bash
composer require "anthropic-ai/sdk" "guzzlehttp/guzzle:^7"
```

C# installs a single package that carries Foundry in its name:

```bash
dotnet add package Anthropic.Foundry
```

Anthropic's client SDKs support Microsoft Foundry through either a platform-specific package or a client class, so install commands vary by language. C# has the platform-specific `Anthropic.Foundry` package, while PHP installs the general `anthropic-ai/sdk` package. Keep the `^7` constraint on `guzzlehttp/guzzle` when you copy the PHP command.